**Where a subagent's worktree branches from**

A Claude Code subagent that runs in its own git worktree, a separate working directory with its own branch, starts from your repository's default branch unless you change a setting. That matches what `--worktree` does for a whole session, since the two use one base branch. To have subagent worktrees begin at your local `HEAD` instead, give the `worktree.baseRef` setting the value `"head"`.